Before submitting anything, a developer at a wholesale bakery wants a small pre-flight script for the root file that will secure Claude's access to the delivery-route tools. What should the script test about the file itself?

For an MCP tunnel in Claude Enterprise, the certificate authority (CA) file has four checkable properties. It is PEM-encoded. It holds exactly one certificate, so a bundle of several does not qualify. Its size is at most 8 kB. The certificate's signature is SHA-256 or stronger. The bakery's first attempt is a 2 kB PEM file with one certificate, but it was signed with SHA-1, so the script flags it and the developer reissues the root with SHA-256. These checks cover only part of the requirements; type, key, validity and extensions have rules too, and a successful upload doesn't prove that all are met.